**As far as I know, the Claude Messages API makes me resend the entire chat history on every turn. Any way around that in TypeScript?**

There is one: message threads, a beta feature in the Anthropic TypeScript SDK. A message thread keeps the conversation on the server, so each request carries only the new messages and leaves out the earlier history.

You create one with `client.beta.messages.thread(...)`, which accepts the same params that `create()` accepts, such as `model`, `max_tokens` and `system`. Creating the thread makes no request: nothing is sent until the first turn.

```ts
const thread = client.beta.messages.thread({
  model: 'claude-sonnet-5-6',
  max_tokens: 1024,
});
```

The first `thread.send(...)` is what reaches the API.